**Claude Science Set up and organizations with special data configurations**

The Claude Science **Set up** flow in Claude leaves **Allow members to add previous Claude Science app work** untouched for certain organizations: those with HIPAA or FERPA compliance enabled, customer-managed encryption keys (CMEK), or zero data retention for Claude Code. An admin there has to turn the setting on manually in **Organization settings > Claude Science** before members can add work from the standalone app. Where an organization's data and compliance configuration isn't supported yet, the setting may not be available, and if it is, it stays off until an admin enables it.